Measured search is the name for a staged way of lowering the latency of a Claude API workload, in which many possible changes are weighed against each other on an eval. It rests on three conditions. The project has an eval that covers this particular workload, the person asking wants many changes compared, and a budget for measuring has been approved or is about to be. When any one of the three is missing, the method does not apply, and the approach to use is trying one change at a time.